Bring Your Own PIN (BYOP), the Zoom Cobrowse SDK mode in which the app provides the PIN code that connects agent and customer, enables three things according to the get-started guide in the Zoom plugin (anthropics/knowledge-work-plugins). It allows integration with existing support ticket systems. It allows case or ticket IDs to be used as PINs. It also enables npm integration for a custom agent UI.